**Self-check: three features of Claude in Chrome that are easy to confuse**

Claude in Chrome is the Google Chrome extension for paid Claude plans (Pro, Max, Ultra, Team, and Enterprise). Three of its capabilities involve information passing between you, Claude, and a web page: visual context sharing, image uploads, and console logs. Match each scenario to one of them before reading the answer.

**Scenario 1.** A settings page has dozens of similar fields, and you want Claude to change one of them.

*Answer: visual context sharing.* Capture a screenshot of that specific screen region, or upload an image, to point Claude to the exact field, button, or detail. Showing is much faster than describing a complex layout in words. Here the picture is information for Claude.

**Scenario 2.** An online form asks for a photo as an attachment, and you have the photo ready.

*Answer: image uploads.* Give Claude the image and tell it where to upload it. The same approach covers an expense report or a picture upload. In this case the picture is headed for the website.

**Scenario 3.** A page you built looks fine, but a button does nothing when clicked, and you want help finding out why.

*Answer: console logs.* Claude can read the browser's console output, which includes errors, network requests, and DOM state. Developers can use this to identify and debug problems while staying in the browser.

Scenarios 1 and 2 both start with an image, and the difference is its purpose: one directs Claude's attention, and the other supplies a file for Claude to upload.